The test folder of an interactive-fiction studio tool is full of deliberately nasty prompts, written to stress Claude integrations. A developer plans to reuse them to confirm that a newly approved publisher is wired up correctly, and to leave the publisher's identifier off because the calls are only a trial.

Both choices are wrong for verifying an Enterprise Frontier Safeguards (EFS) setup. When the platform holds the bucket, test requests carry the customer's user profile ID in the `anthropic-user-profile-id` header and go through the workspace with EFS on. Anthropic attributes them to that customer, so the content should be harmless, such as a request to describe a quiet village square.

The setup works when new objects appear under `slab/` or `safeguards-data/slab/` in the bucket. Real traffic follows 10 minutes after the first new object.